**I keep hearing "substitution, not addition" in discussions about lowering model spend on Claude apps. What does it mean in practice?**

It tells you when cheap tokens save money. Substitution means the cheap model does the work instead of the strong model, and that can pay. Addition means you keep the strong lead and place a cheap helper beside it, and that never pays. So moving a whole workload to a lower-tier model that passes your eval is a legitimate cost lever, while bolting a helper onto your existing lead is not, because the lead spends its own tokens consuming the help. The rule reflects measurements on representative benchmark evals, so confirm the numbers on your own eval.